**Troubleshooting: no thinking block, or a lost prompt cache, when using Claude's effort parameter**

*Symptom: a response in an agent loop has no thinking block, although effort is high.*
Look at what the request contained. In a tool-use loop on the Claude API, a follow-up request whose only job is to process tool results may go without thinking, whatever the effort level. A high setting does not guarantee a thinking block on those turns.

*Symptom: simple prompts get answers with no thinking at `low` effort.*
This is expected. Lower effort levels let Claude bypass thinking altogether on simpler problems. Higher levels make it think more readily and for longer, so raise the level if the task needs that. Effort still applies to a response that has no thinking in it.

*Symptom: cached prefixes from earlier turns stop being reused after an effort change.*
Compare the top-level `output_config.effort` on consecutive Messages API requests. That value applies to the request as a whole and influences how the prompt is rendered, so altering it between requests can invalidate prefixes that prompt caching stored earlier. There are two remedies:

* On a model that supports per-message effort, set the new level through a `system` message inside `messages`. This changes effort mid-conversation and preserves the cache.
* On a model that lacks per-message effort, fix the level when the session begins and hold the top-level value steady for its whole length.